**The macOS Microphone list and Claude Code voice dictation**

System Settings → Privacy & Security → Microphone is the macOS pane where you grant a terminal app the microphone access that Claude Code voice dictation needs. A terminal app is sometimes missing from this list, and then there is no toggle to enable. In that situation, reset the microphone permission state for the terminal. After the reset and a relaunch of the terminal, the next run of `/voice`, the command that enables dictation, triggers a fresh macOS permission prompt.